# Troubleshooting: an `Agent` call returns `async_launched` instead of a result

**Applies to:** the Python Agent SDK and Claude Code's built-in `Agent` tool, which launches a new agent for a delegated task.

**Symptom.** The main agent calls `Agent`, and the output has `status: "async_launched"` with no `content` blocks.

**Cause.** Claude left `run_in_background` out of the call. For a call from the main agent, the default in that case is to run the new agent in the background without waiting for it.

**What the output gives you.** `agentId` identifies the launched agent, `description` and `prompt` repeat the task, and `isAsync` is True on background launches. `outputFile` is the path to the task output file, and `canReadOutputFile` says whether that file can be read directly. `resolvedModel` is the model in use when the agent moved to the background. `modelsUsed` lists the models used before that point, in order with consecutive repeats collapsed, and is set only if the model was swapped mid-run. That field and the backgrounding-time meaning of `resolvedModel` need Claude Code v2.1.212 or later.

**Related symptom: a subagent waits.** The default is the opposite one level down. A subagent that calls `Agent` without `run_in_background` waits for the agent it started. The exception is a new agent whose definition sets `background` to `True`, which runs in the background.

**Check the version.** In Python SDK releases earlier than v0.2.169, agents started by subagents also ran in the background by default. v0.2.169 was the first release to bundle Claude Code v2.1.302 or later, so nested calls behave differently on either side of it.